**If a stream stalls, does my Go program hang forever?**

*I'm fairly new to streaming from the Claude API. Suppose the response starts and then no more data arrives. Do I need to build my own watchdog?*

The Anthropic Go SDK already includes one. Once a stream has started, it fails by default if 5 minutes pass with no data. This limit measures silence, not the stream's total length.

You can change it with `option.WithStreamIdleTimeout()`, passed either to the client, where it applies to that client's requests, or to one individual request. A value of `0` means no limit:

```go
client := anthropic.NewClient(
	option.WithStreamIdleTimeout(0), // no idle limit
)
```

To bound the whole call rather than the quiet gaps, pass a context that has a timeout.